Pointing a coding session at a remote machine is possible from both Mac and Linux. That coverage dates from April 14, 2026, when Anthropic extended SSH support to Mac alongside Linux. Local sessions and cloud sessions are still available as before. The app offering these options for where sessions run is the redesigned Claude Code desktop app.